**instanceId, componentId, stateId. Three IDs for one widget in the claude-agent-sdk-demos email agent. What's the difference?**

They are the three string fields of `ComponentInstance`, the TypeScript object an action returns to have a component rendered, as defined in the UI State and Components Specification for the email agent in `anthropics/claude-agent-sdk-demos`. Each answers a different question. `componentId` says which component template to use, such as `'spending_chart'`. `stateId` says which UI state instance (the stored data) to bind to, such as `'financial_dashboard'`. `instanceId` identifies this particular render and is unique to it.

```typescript
interface ComponentInstance {
  instanceId: string;  // unique ID for this render
  componentId: string; // component template ID
  stateId: string;     // UI state instance to bind to
}
```